**I see `max_live_threads_per_run` and `max_live_threads` among the workflow settings for self-hosted Claude Managed Agents. What's the difference, and when would I lower them?**

Both control how many agents work at once in dynamic workflows (beta), where an agent-written script starts many agents as threads of the session. `workflows.max_live_threads_per_run` applies to each new run, while `workflows.max_live_threads` covers all of a session's runs.

Lower them when runs overshoot the session budget by too much. At the moment a session reaches its budget, each running agent completes its current model request, so fewer simultaneous agents means a smaller overrun. Edit the values in the settings file, then apply the change. The number of agents that each new run can start is a separate setting, `workflows.max_agents_per_run`.